Kwame is connecting his university lab's identity provider to Google Cloud for Claude Code. His first tester gets `one of these is missing, too long, or can't be used`, followed by `audience, userProject, authFlow, oidc`.

These names point to the in-app Workforce Identity sign-in fields on the **Connection** page of the Enterprise Admin Console. **Workforce Identity audience** needs a value in this form:

```
//iam.googleapis.com/locations/global/workforcePools/POOL/providers/PROVIDER
```

Under **Workforce Identity IdP (OIDC)**, Kwame fills in **Client ID**, plus either **Issuer URL** or both **Authorization URL** and **Token URL**. Every one of those addresses starts with `https://`. If he entered something in **Workforce Identity billing project**, he checks that it is a Google Cloud project ID or project number. Until the fields are right, Claude Code refuses each prompt.